Idiolect, the Claude marketplace plugin that makes Claude write in a user's real voice, provides four tools:

- `get_my_voice`
- `score_voice`
- `rewrite_in_voice`
- `draft_in_voice`

These four names make up the full tool list shown on the Idiolect marketplace page, where the plugin can be added to Claude.